**Claude Desktop settings that produce deny and ask rules**

`builtinToolPolicy`, `disabledBuiltinTools`, read-only folders, and the `toolPolicy` of a managed MCP server are among the Claude Desktop settings that generate deny and ask permission rules. These are the rules that the policy check in Claude Desktop 3.6556.1 or later looks for when it asks Claude Code on an SSH host what applies there. The entries that count are:

* `builtinToolPolicy` entries with a value other than `allow`
* scoped `disabledBuiltinTools` entries, for example `Bash(curl *)`
* read-only folders
* `toolPolicy` entries set to `blocked` or `ask`